Before approving a new add-on for her team's Claude setup, an engineering manager at a travel agency wants a plain list of what the add-on exposes. Her developers have asked for Jentic, the Claude marketplace listing for searching more than 10,000 APIs.

The Jentic listing names three tools, which are the functions that Claude can call once Jentic is added:

```
search_apis
load_execution_info
execute
```

The names are `search_apis`, `load_execution_info` and `execute`, written in lowercase, with underscores in the first two. Jentic's stated purpose is to let a user describe what they are building in plain language and get back fitting APIs with their endpoints, auth and rate limits. The manager can record these three tool names in her review and find the listing at claude.com/marketplace/plugins/jentic.